**Q: I figured a resumption token was like an ID that I could keep around. Can I pause on Friday and finish on Monday?**

Not with that token. A resumption token from Resumable Messages, the Claude API beta enabled by the `resumption-2026-10-08` header, expires after 24 hours. The token is the value in `stop_details.resumption` that a paused response returns so that a later request can continue the same assistant turn, and a weekend gap is well past its lifetime. Plan to resume within the 24 hours. If a longer delay is possible, save any incomplete text along with the request and the complete blocks, in case you have to continue without a token.